The `references/` folder of the scvi-tools skill, in Anthropic's Bio-Research plugin, holds twelve workflow files. Nine are tied to particular models or methods: `scrna_integration.md` (scVI/scANVI batch correction), `atac_peakvi.md`, `citeseq_totalvi.md`, `multiome_multivi.md`, `spatial_deconvolution.md` (DestVI), `label_transfer.md` (scANVI reference mapping), `scarches_mapping.md` (query-to-reference mapping), `batch_correction_sysvi.md` and `rna_velocity_velovi.md`. Three are general: `environment_setup.md` covers installation, GPU and version info, `data_preparation.md` covers formatting data for any model, and `troubleshooting.md` covers common issues and solutions.